**Removing a memory or redacting a memory version (Claude API beta)**

To remove one memory from a memory store, a Claude API beta caller sends DELETE to that memory's path:

```
DELETE /v1/memory_stores/{memory_store_id}/memories/{memory_id}
```

Redacting a version is a separate operation that uses POST and a `/redact` suffix:

```
POST /v1/memory_stores/{memory_store_id}/memory_versions/{memory_version_id}/redact
```

Versions can be viewed together or one at a time with GET:

```
GET /v1/memory_stores/{memory_store_id}/memory_versions
GET /v1/memory_stores/{memory_store_id}/memory_versions/{memory_version_id}
```

In order, these four calls are named Delete a Memory, Redact a Memory Version, List Memory Versions and Retrieve a Memory Version.